**Deleting**, a status in the Claude Console, applies to a storage destination in the Enterprise Frontier Safeguards beta. A storage destination here is customer-owned storage: the customer's own Amazon S3 or Google Cloud Storage bucket. The status means that Anthropic is finishing a delete of that destination, and you can't use the destination while it has this status.